**Q: I want Claude Tag sessions to reach only the docs area of a site. If I give my Bundle rule the path `/docs`, is that treated as a prefix?**

No. The optional `match.path_patterns` field of the Claude API's beta Create Bundle Domain endpoint (`POST /v1/organizations/claude_tag/bundles/{bundle_id}/domains`) holds RE2 regular expressions, and a pattern can match anywhere in the path. An unanchored `/docs` therefore also matches a path such as `/archive/docs`. Anchor the expression when you mean a prefix: `^/docs(/|$)` matches `/docs` and the paths below it.

If you omit the field, it defaults to null, and the Bundle Domain (the Bundle's network rule) covers every path.

```json
{
  "action": {"type": "allow"},
  "match": {
    "hosts": ["example.com"],
    "path_patterns": ["^/docs(/|$)"]
  }
}
```